**Worked example: registering an `azurewebsites.net` MCP server in Microsoft Entra ID for Claude**

A developer hosts an MCP server at `https://orders-mcp.azurewebsites.net/mcp`, validates token audiences with Azure App Service Authentication, and wants to use the server as a connector in Claude. Sign-in fails with Entra's `AADSTS9010010` error, so the URL has to be registered as an Application ID URI.

She has two app registrations, one for the OAuth client and one for the API, and opens the API one in the Microsoft Entra admin center.

Her tenant hasn't verified `*.azurewebsites.net`, and Entra by default rejects such a URL while the registration issues v1.0 access tokens. Moving to v2.0 changes the tokens that every calling app receives for this API, so she first confirms that each service validating them, the MCP server included, accepts three of the differences: `iss` changes and ends in `/v2.0`, `aud` holds the API app's Application (client) ID, and `upn` is absent by default. She also notes that, while the URL is registered, returning to v1.0 requires a tenant administrator's exemption from Microsoft's identifier URI restrictions.

In **Manifest** she sets this value in the `api` object and selects **Save** before touching the URL:

```json
"api": {
  "requestedAccessTokenVersion": 2
}
```

Next, under **Expose an API**, she adds `https://orders-mcp.azurewebsites.net/mcp` as an additional Application ID URI, with the path and with no trailing slash, because the value has to match exactly.

Her server checks the audience, so she adds the API app's Application (client) ID and its `api://` URI to **Allowed token audiences**, taking care not to confuse it with **Allowed client applications**, a different list. Had the registration stayed on v1.0 tokens, the MCP server URL would belong in the audience list too, since `aud` can then be that URL.